**Q: I finished typing in the Go weather server from the MCP tutorial. Does Claude for Desktop read my `main.go`, or do I need to do something with it first?**

Compile it first. For the Go weather server in the Model Context Protocol (MCP) tutorial, Claude for Desktop launches a compiled binary. From the project directory, run:

```bash
go build -o weather .
```

The binary will be at `./weather`. You then put its absolute path in the `command` field of the server's entry under `mcpServers` in `claude_desktop_config.json`, the Claude for Desktop configuration file, and restart the app. On Windows, the configured path needs the `.exe` extension, as in `weather.exe`. The tutorial's Go version requires Go 1.25 or higher, which you can check with `go version`.